**Case study: the lookup tool that seemed slow**

A team ran a Claude Managed Agents (beta) multiagent session with three subagents, each in its own session thread. One subagent called a custom tool, an inventory lookup that the team's client executed. The lookup itself was quick, yet the subagent waited a long time for its result.

The handler did nothing until `session.status_idle` appeared on the primary thread, the session-level event stream. A session goes `idle` only when no thread is `running`. The other two subagents were still busy, so the session-level idle event came long after the call.

The first proposed fix was to react to the thread-level event. A subagent that waits on the client shows on the primary thread as `session.thread_status_idle`, with `session_thread_id`, `agent_name` and a stop reason such as:

```json
{"type": "requires_action", "event_ids": ["sevt_01XYZ..."]}
```

A reviewer raised an ordering problem. This idle event can precede the `agent.tool_use`, `agent.mcp_tool_use` or `agent.custom_tool_use` events listed in its `event_ids`. For permission requests the consequence is concrete: a `user.tool_confirmation` sent before the call's event has arrived can return a 400 error.

The team chose the cross-posted `agent.custom_tool_use` event as the trigger, since a client can act on each call's outcome as soon as that event arrives, without waiting for the session to go idle. The client returns the lookup as `user.custom_tool_result` with `custom_tool_use_id`. Permission answers go out as `user.tool_confirmation` with `tool_use_id`. The handler needed no routing table, because the server sends each response to the right thread.